**Q: Microsoft Foundry, deleting a skill version. How do I pass the key, and what's the URL?**

Pass the key in an `api-key` header. The Delete Skill Version request on Microsoft Foundry goes to your Foundry resource's host under `services.ai.azure.com`, with `/anthropic` in front of the usual `/v1/skills/{skill_id}/versions/{version}` path:

```bash
curl https://$ANTHROPIC_FOUNDRY_RESOURCE.services.ai.azure.com/anthropic/v1/skills/$SKILL_ID/versions/$VERSION \
    -X DELETE \
    -H 'anthropic-version: 2026-10-21' \
    -H "api-key: $ANTHROPIC_FOUNDRY_API_KEY"
```

`ANTHROPIC_FOUNDRY_RESOURCE` is the resource that forms the subdomain, and `ANTHROPIC_FOUNDRY_API_KEY` is the Foundry key. `SKILL_ID` identifies the skill and `VERSION` the version to delete. The direct Claude API call on `api.anthropic.com` differs here, sending its key as `Authorization: Bearer $ANTHROPIC_API_KEY`.